# Pull Requests as Workstreams in the project-artifact Plugin

The project-artifact plugin, found at `plugins/project-artifact` in Anthropic's `anthropics/claude-plugins-official` repository, generates a tabbed HTML status page for a project with several workstreams tracked over time. Its skill includes a file, `swe.md`, for software projects in which each workstream is a pull request (PR). That file adds to the skill's main `SKILL.md`, all of which still applies. Only one thing really departs from the base template: a numbering convention for PRs. The remainder of `swe.md` explains how to pull PR state, supplies an HTML fragment for writing up an individual PR, and lists optional additions for heavyweight projects.

## The X.Y convention

Each PR receives a two-part number. The first part, `X`, is the stage, and it goes up when a PR is blocked on the previous stage. The second part, `Y`, distinguishes PRs that can land in parallel inside one stage. PRs `1.1` and `1.2` therefore proceed alongside `1.0`, while `2.0` has to wait until everything in stage 1 is merged. The skill tells Claude not to draw a DAG (a dependency graph), since the numbers already express the order.

## Stages before and after the work

The numbering is useful before any PR exists. While a project is still a proposal, the Workstreams tab lists the planned X.Y sequence, with `next` status pills. Per-PR detail at that point reads "no commits yet — fills in once the branch is cut", and no commit SHAs are made up.

At the other end, recently merged PRs supply the done rows. They are fetched with `gh pr list` and these flags:

```bash
--state merged --json number,title,url,mergedAt --limit 40
```

Once every PR in a stage has merged, the stage shrinks to a single summary row, "N PRs, all merged".